**Claude Code and existing security tools**

Claude Code, the agentic coding tool at the center of Anthropic's guide "Scaling agentic coding across your organization", can help a team write more secure code, according to that guide. Anthropic attaches a limit to the claim. It recommends using Claude Code alongside the security tools that the team already has, and it advises against treating Claude Code as a replacement for them.